**`disableAllHooks` (Claude Code setting)**

`disableAllHooks` turns off hooks, any custom status line, and any custom file suggestion command in Claude Code. Its purpose is to switch these off temporarily without deleting them from your settings. The key is a Boolean and is unset by default, so hooks run. It can go in any settings file (user, project, local or managed), but only managed settings can disable managed hooks. If several files set it, the value with the highest precedence applies.

```json
{
  "disableAllHooks": true
}
```